The head of a compliance desk faces a queue of flagged items each morning, and the in-house lawyer next door has a stack of documents waiting for an initial read. Both want to know where an AI system helps and where it should stop. Anthropic's guide "The AI investment firm" places their work in the middle-office compliance and legal seat. Claude takes on alert case prep and first-pass reviews. The call on each case and negotiation stay with the team. The guide's operating model has Claude doing routine work and people making the decisions, so Claude prepares a case or does the first review, and the compliance head and lawyer decide the outcome and conduct any negotiation.